The curl-and-jq pipeline below is the shell pattern for fetching a GitHub OIDC identity token, which Workload Identity Federation then exchanges for a short-lived Anthropic access token for the Claude API:

```bash
curl -sS -H "Authorization: Bearer $ACTIONS_ID_TOKEN_REQUEST_TOKEN" \
  "$ACTIONS_ID_TOKEN_REQUEST_URL&audience=https://api.anthropic.com" \
  | jq -r .value > /tmp/gha-jwt
```

The GitHub Actions runner exposes both `ACTIONS_ID_TOKEN_REQUEST_*` variables inside the job, which needs the `id-token: write` permission. The request token acts as the bearer credential, the audience is appended as a query parameter, and `jq -r .value` extracts the JWT that lands in `/tmp/gha-jwt`.